**Q: My startup is on the Claude Team plan. I assumed the subscription and the Claude API were totally separate, so I'd have to purchase credits before writing any code. Right?**

Not necessarily. The Team plan includes monthly API credits, and claiming them is one of the ways to get started with the Claude API. The same holds for the Claude Max and Ultra plans. These credits come from the subscription: a new API account includes no free credits on its own, and the API has no free tier. A developer without a Max, Ultra, or Team plan can instead buy credits on the Claude Console's Billing page (`platform.claude.com/spending/billing`), where purchases begin at $5 USD.